A sports-news digest ran fine for weeks. One morning its agent's online lookups all started failing, yet sessions kept going and no one had touched the agent's configuration or deployed code.

One place to check is the organization-level setting. In Claude Managed Agents, the organization's web search and web fetch settings on the Claude Console's **Capabilities** page (`https://platform.claude.com/settings/capabilities`) apply inside sessions too. If an admin turns one of these tools off there, calls to it return an error result to the agent, and the session continues. Having `enabled: true` on the `web_search` or `web_fetch` entry of `agent_toolset_20260401` does not avoid this, because the organization's setting applies as well. The developer should look at that page, or ask an admin, to see whether the tool was switched off for the organization.